**Custom signature code and Claude connectors**

A developer building automatic sign-in for a Claude connector needs to verify the signature on each JWT that arrives at the token endpoint. That verification should not be custom-written code. It should come from the authorization server product's own JWT validation or its vendor's library. The warning applies to identity assertions in Enterprise Managed Auth, the Claude Team and Enterprise feature that lets an organization connect its users to an MCP server with no per-user OAuth consent screen.